A user who wants to see how Claude worked its way toward an answer, and who wants the model to spend time reasoning about a hard problem before replying, needs a feature that does both. Claude has one: it reasons first, exposes that reasoning for inspection, and then writes the response. This advanced reasoning feature is called extended thinking, and it has to be enabled, as taught in the Claude Academy course on using Claude with Google Cloud's Vertex AI.